**What do I pass to the Claude API token counter in TypeScript, and where does the number come back?**

Token counting measures a request's input before you send it. Call `client.messages.countTokens` with the model, the conversation in `messages`, and the `system` prompt. The count comes back in the `input_tokens` field of the response.

```typescript
const countResponse = await client.messages.countTokens({
  model: "claude-opus-5-6",
  messages: messages,
  system: system,
});

console.log(countResponse.input_tokens);
```

Here `messages` and `system` are the same values that you intend to use in the real `client.messages.create` request, and `client` is an `Anthropic` instance from `@anthropic-ai/sdk`. The method is asynchronous, so await it before reading `countResponse.input_tokens`.